A single SDK call is enough to erase an Agent Skill and its entire version history on the Claude API once requests no longer carry the `skills-2025-10-02` beta header. A developer might expect the beta namespace to stay cautious and refuse while versions remain, as the beta did. After migration it does not refuse, and the choice of namespace has no effect on the outcome. In PHP, for instance, this applies equally to `$client->skills` and `$client->beta->skills`. In the general spelling, the two namespaces are `client.skills` and `client.beta.skills`.